The last Claude Console check for Enterprise Frontier Safeguards (EFS), a beta feature, is a setting labeled **Cases, transcripts**. On Claude Models on Google Cloud (Anthropic managed), you reach it by opening the Workspaces page at https://platform.claude.com/settings/workspaces, selecting the workspace that you set up for EFS, and looking under **Data retention**. The setting passes when it names your own Cloud Storage bucket. It fails when it's absent or names anything else. After a failure, don't send real traffic to the workspace until you've contacted your Anthropic account team.